**Choosing which claude.ai skills sync to Claude Code**

A user decides whether a particular skill syncs to Claude Code by switching it on or off in the skills settings on claude.ai. That control covers most skills on the account but has an exception. Some skills supplied by Anthropic are always part of the sync, so their inclusion isn't decided by a toggle. Examples of these always-synced skills are `xlsx` and `pdf`.